**Which image libraries for a Claude Fable 5.1 vision container? Anything exotic?**

Nothing exotic. Basic image-processing libraries are what the container needs, and PIL and OpenCV are the named examples. The container here is the environment that Claude Fable 5.1 can access while it runs as an agent on a vision task, and it also holds the raw images or videos being examined. The libraries let the model work on those files iteratively: analyze, crop a region, and visually verify the result. That loop is how Claude Fable 5.1 does its best work on complex inputs such as dense charts. PIL and OpenCV are examples of the category, so read them as a starting point and not as a closed list.